A platform engineer at a game studio built an internal relay server that forwards AI requests to whichever upstream service it is set to use. Artists ask who ends up processing their chats, and he is tempted to answer "just our relay".

The relay is an LLM gateway, one of the endpoints supported by Claude Desktop on third-party (3P), the deployment mode that routes inference through a provider the organization configures. For a gateway the organization operates, data handling depends on the upstream provider the gateway routes each request to. His answer therefore comes from the routing rules, and it can differ between requests if they go to different upstream providers.

Claude Desktop on 3P can also point at the Anthropic API directly. In that setup, Anthropic processes conversation data under the organization's Anthropic agreement.